**So the MCP Filesystems Working Group is basically porting POSIX into the protocol?**

No. A complete mapping of POSIX, or of any other operating system's filesystem API, is explicitly out of scope in the group's charter. The working group will pick the filesystem semantics that fit a client-server protocol like the Model Context Protocol and apply them to Resources. Where it leaves something out, it will document the rationale for the exclusion. Familiar names such as `readdir`, `stat` and `seek` appear in its plans, but a POSIX call existing does not mean MCP will get an equivalent.